**Decision guide: when research on a classification test comes back thin**

The worker-classification skill in Anthropic's employment-legal plugin (claude-for-legal repository) has Claude research which test governs a proposed worker engagement. The skill notes that jurisdictions commonly use one or more of an ABC test, an economic-realities test, a common-law right-to-control test, a hybrid, or a purpose-specific statutory test. A rule named "no silent supplement" covers the case where that research falls short.

**If the configured legal research tool returns few or no results for a jurisdiction-and-purpose combination,** Claude is to report what was found and stop. It may not fill the gap from web search or model knowledge without asking. The message it gives begins: "The search returned [N] results from [tool]. Coverage appears thin for [jurisdiction / purpose / test]."

**The user then picks among four options:**

1. Broaden the search query.
2. Try a different research tool.
3. Search the web, with results tagged `[web search — verify]` and checked against a primary source before anyone relies on them.
4. Flag the point as unverified and stop.

The choice is handed over because a lawyer decides whether to accept lower-confidence sources.

**Whichever route produces a citation, it carries a tag showing its origin:**

- From a legal research connector: `[Westlaw]`, `[CourtListener]` or the MCP tool name.
- From web search: `[web search — verify]`.
- Recalled from training data: `[model knowledge — verify]`.
- Supplied by the attorney: `[user provided]`.

**If a tag contains `verify`,** the citation has a higher fabrication risk and should be checked first. Claude is instructed never to strip or collapse the tags.